What does a Managed Agents session currently have attached? Java code finds out by looping over the session's resources and branching on the kind of each `entry`, since an entry is a discriminated union that holds one variant. When `entry.isFile()` is true, read it with `entry.asFile()`. When `entry.isGitHubRepository()` is true, use `entry.asGitHubRepository()`. Both results offer `id()` and `_type()`. The collection to iterate in the Anthropic Java SDK is the beta expression `client.beta().sessions().resources().list(session.id()).data()`.